"Why should I spend a quarter of an hour answering questions?" asks Leila, an AI governance counsel with a full inbox and a new tool to set up.

The cold-start-interview skill, the setup interview of the ai-governance-legal plugin in Anthropic's claude-for-legal repository, gives Claude an explanation to offer when a user pushes back on the time cost. Every triage, impact assessment, vendor review and policy-monitor sweep reads from the configuration that the interview writes, so a generic configuration gives generic output. That means a default use-case registry, default red lines, a default vendor-AI position matrix, and a triage that treats a resume-screening tool the same as an expense-anomaly flagger.

According to the skill, three answers make the difference: whether Leila's company is a builder or a deployer of AI, where its red lines are, and what it requires from vendors.